Vault credentials in Claude Managed Agents (beta) apply to every thread of a multiagent session. A vault is the collection of third-party credentials for an end user, attached through `vault_ids` when the session is created. Within the session, an agent whose own definition declares the matching MCP server authenticates with these credentials. The match is made on the MCP credential's `mcp_server_url`, the URL of the server that the credential belongs to.